**Code review: a Python helper that predicts feature availability with review off**

The helper below makes no API calls. It encodes Claude Platform's rules for a workspace where Anthropic Human Review (review by Anthropic staff of automated safety monitoring findings) is off. EFS means Enterprise Frontier Safeguards.

```python
def features_with_review_off(uses_efs):
    return {
        "agent_sessions": uses_efs,
        "dreams": uses_efs,
        "batch": True,
    }
```

**Comment 1.** EFS alone isn't enough for Claude Managed Agents sessions. Access must be direct rather than through a cloud provider, EFS must serve your own organization rather than be offered to customers, and no user profile may be attached.

**Comment 2.** `dreams` should be constant. Claude Managed Agents dreams don't run in any workspace with review off. App Attest is missing from the result, and it doesn't work there either.

**Comment 3.** `batch` ignores Legacy Zero Data Retention (ZDR). An organization with that arrangement can't use the Batch API with review off, even after a workspace moves to EFS. Its fallback is the Messages API or a workspace with review on.

```python
def features_with_review_off(direct, efs_for_own_org,
                             has_user_profile, org_has_legacy_zdr):
    return {
        "agent_sessions": direct and efs_for_own_org and not has_user_profile,
        "dreams": False,
        "app_attest": False,
        "batch": not org_has_legacy_zdr,
    }
```

**Comment 4.** Callers should apply `agent_sessions` to existing sessions too, since turning review off can stop those as well as new ones.

**Comment 5.** Don't replace this check with a trial request. A workspace that can't run sessions usually answers session creation, or a message to a session, with a 400 error coded `workspace_human_review_disabled`. Some workspaces accept the request, though, and the failure appears once the session runs. When the helper returns `False` for a needed Claude Managed Agents feature, use a workspace with review on.